Reading a target profile for the first time, a new hire on an acquisitions team asks why it gives space to research spending and to cash flow as a share of earnings. The reference file for S&P Global's Corporate Development (Corp Dev) tear sheet gives a reason for each. By its account, R&D intensity signals how much of the target's value is in intellectual property (IP) versus services; the Financial Summary shows it in the row R&D as % of Revenue. FCF conversion, which is free cash flow divided by EBITDA, signals integration complexity, because high-capex businesses are harder to integrate. She can read the first row for where the value sits and the second for how hard combining the businesses may be.